Among the tools that the Ticket Tailor plugin for Claude lists are one named for events and four named for event series. The event tool is `event_by_id_get`. The four event series tools are:

```
event_series_create
event_series_get
event_series_by_id_get
event_series_delete
```

By their names, these cover creating a series, getting series, getting a series by its ID, and deleting a series.